**`sessions.create` and `sessions.events.send` in Managed Agents**

`client.beta.sessions.create` starts a Managed Agents session for a given agent in a given environment, and `client.beta.sessions.events.send` delivers input to that session as events. A question travels as a `user.message` event with a text content block. Both calls sit in the beta namespace of the Python SDK and take a `betas` argument.

```python
solo_session = client.beta.sessions.create(agent=solo.id, environment_id=env.id, betas=BETAS)
client.beta.sessions.events.send(
    solo_session.id,
    betas=BETAS,
    events=[{"type": "user.message", "content": [{"type": "text", "text": QUESTION}]}],
)
```

In the Claude Cookbook orchestrator-pattern notebook, `env` is the same environment for the solo session and for the team session.